**Telling whether a telemetry test passed**

A 200 status from a telemetry test in the Claude API does not mean that the destination accepted the test span, because 200 is also returned when the destination's answer was not a 2xx status. Read the type of `result` instead: `success` marks one outcome, while `failure` comes with the reason in `error`. This is how `POST /v1/organizations/telemetry_destinations/{destination_id}/test`, the Test a Telemetry Destination endpoint, reports.